**Checking Slack IDs before sending them**

A CSV cleanup step at a school district's help-desk project lowercases every column. Since it was added, requests that filter by Slack channel fail with `400`.

The Claude Tag API (beta, Claude Enterprise organizations only) validates Slack's own ID in a query parameter or under `slack` in a request body. It returns `400` when the ID:

- Starts with the wrong letter, as the API's own `slch_` or `slws_` IDs do.
- Has anything other than capital letters and digits after its first letter.
- Is longer than 32 characters.

Channel IDs start with `C` or `G`, and workspace IDs start with `T`, or `E` for an Enterprise Grid. The developer should stop lowercasing that column. A local Python check can catch these three format errors early:

```python
import re

def channel_id_format_ok(value):
    return re.fullmatch(r"[CG][A-Z0-9]{0,31}", value) is not None
```